An HR manager has a chart of how new hires are onboarded, but it has fallen behind. A laptop-ordering step is missing, the branch for remote staff is tangled, and nobody can tell which department handles what.

The `lucid-create-flowchart` skill in the Lucid plugin for Claude creates or edits Lucid flowcharts and process maps. Its scope includes ownership swimlanes (lanes that group steps by who owns them), inserting steps and reorganizing branches. It is meant for requests where the view shows process steps and decisions, which describes an onboarding chart.

Each of her problems matches one of those abilities. She can ask Claude to insert the laptop step, reorganize the remote-staff branch and arrange the steps in swimlanes by department. The skill also creates new flowcharts, so it would apply if she had no chart yet.